An exporter selector such as `OTEL_LOGS_EXPORTER` chooses the exporter for one Claude Code OpenTelemetry signal. A repository's `.claude/settings.json` or `.claude/settings.local.json` can set a selector to `none` and turn that signal off, even though Claude Code otherwise ignores exporter variables in those files. This has no effect when managed settings, a `--settings` file, or the environment you start Claude Code from sets the same variable.

```json
{
  "env": {
    "OTEL_LOGS_EXPORTER": "none"
  }
}
```